Which files can Claude read, change or remove during a Claude Cowork task? The answer depends on the folder the user has pointed it at. Reading and writing are bounded by that folder, and so is deleting, which additionally requires the user's confirmation. For someone who wants mistakes to stay away from important files, no other precaution in Cowork has as much effect as the choice of folder.